goose is the codename of an open source AI agent for creating SQL queries, described in a customer testimonial on Anthropic's financial services page. The customer said that 75% of its engineers saved 8 to 10+ hours every week using the agent. On model choice, the testimonial reads: "For the tasks we care about measuring specifically, the Claude family has performed the best." The claim is the customer's own and refers to the Claude family rather than to one model version.